"Would four times the test cases be worth writing?" wonders the maker of a knitting-pattern converter on the Claude API. His eval marks each conversion pass or fail, and it holds 25 cases run twice each.

For a pass-rate metric, the noise floor (the half-width of the paired-difference 95% confidence interval) is roughly `1/sqrt(n·R)`, with n cases and R reps per case. In Python:

```python
from math import sqrt

for n, R in [(25, 2), (100, 2)]:
    print(n, R, round(100 / sqrt(n * R)))
# 25 2 14
# 100 2 7
```

Going from 25 to 100 cases at 2 reps moves the floor from about ±14 points to about ±7. Quadrupling the cases therefore only halves the noise. The formula is an approximation and applies to pass rates. Adding reps is the cheaper lever, so he considers that first.